**We have about forty tool definitions in production, none with sample arguments. Are we now missing a required field?**

You aren't. In a Claude API tool definition, `input_examples` is optional, so definitions that carry only `name`, `description` and `input_schema` remain complete. If you decide to add the field, its value is an array of example input objects, and every object in that array has to be valid according to the `input_schema` of the same tool.

Check what kind of tool you're editing first. User-defined tools, where you write the schema yourself, accept `input_examples`. Anthropic-schema client tools, the kind declared by a date-versioned `type`, are a mixed group: only some of them take the field. The `input_examples` row in the tool reference's Tool definition properties table shows which kinds do.